On her first week in a corporate finance group, a trainee is told to start a list of possible acquirers. She knows the client works in logistics, but nobody has given her the company's name yet, and she wonders whether she can begin at all.

She can. The `/buyer-list` command in the Investment Banking plugin, part of Anthropic's GitHub repository anthropics/financial-services, accepts either a company or a sector as its argument, which is the text typed after the command. Its argument hint reads "[company or sector]". When one is provided, the command tells Claude to use it, so a sector is enough:

```
/buyer-list logistics
```

If she types the command with nothing after it, the command tells Claude to ask her for the target company details instead:

```
/buyer-list
```